**Telling a live process from a sleeping loop**

To know whether a Claude Code background session's process is running, check the shape of its icon rather than its color, since the two carry independent information. A running process, or a session that needs your input, is drawn as `✻` or the animated `✽`. A `/loop` session resting between its scheduled iterations displays how many runs it has done plus a countdown, and its icon is `✢`. These shapes appear in agent view, the research-preview screen you open with `claude agents`.